Priyanka runs platform engineering at a logistics company where teams create new GitHub repositories every week, and she keeps adding them to automated pull request review by hand. Claude's Code Review can cover the whole GitHub organization instead. As an Owner or Claude Ship admin of her Claude organization, she opens **Organization settings > Claude Ship** on claude.ai, finds the GitHub organization's row in the **Repositories** table, clicks **Edit**, selects a **Review runs** option, and confirms. Code Review then covers every repository there that the Claude GitHub App can access, including ones added later. This can raise spend significantly. It also requires that her connected GitHub account owns the organization, that the organization is on github.com, and that a monthly spend limit is set for the Claude organization or for Code Review.